**How do I list new skill versions in my organization?**

*I'm new to the Claude Compliance API. I'd like a history of every time someone made a new version of a skill. Which event should I look for?*

Filter `GET /v1/compliance/activities` for `claude_skill_version_created`, using the `activity_types[]` query parameter. Each such activity means a skill gained a new version. The number of that version is in `skill_version`, and `scope` is one of `"organization"`, `"personal"` or `"unspecified"`. Three optional fields help you identify the skill and its owner: `skill_id`, `skill_name` and `owner_user_id`. They can be missing or null, so don't depend on them being filled. One gap to cover: a skill that works as a plugin records `claude_plugin_version_created` in place of the skill type, so include that type too.